`/v1/oauth/token` receives a `POST` whenever a workload using Workload Identity Federation needs an Anthropic access token. The request carries the JWT issued by the workload's identity provider and uses the `jwt-bearer` grant defined in RFC 7523. The response is shaped according to RFC 6749 §5.1. Normally the Anthropic SDK makes this call on the application's behalf. The underlying HTTP request is relevant in two cases: debugging an exchange, or federating with the Claude API from a language that has no SDK support.